An empty submodule directory after a plugin install can trace back to a script that assembles the path at runtime. With a plugin at the root of its marketplace, Claude Code looks at configured paths and at the text of the plugin's files to work out which git submodules hold plugin files, and a path built during execution never shows up there. Versions before v2.1.295 fetched every submodule, so the directory was populated. From v2.1.295, cloning a marketplace brings only the submodules that hold plugin files.